**Reading subagent reports and questions**

Subagents in a Claude Managed Agents (beta) multiagent session send their coordinator reports, and sometimes questions. A client sees these on the primary (session-level) stream, with the sender identified by `from_session_thread_id` and `from_agent_name` and the message itself in `content`. They arrive as `agent.thread_message_received` events. The same event type occurs on other threads' streams too, where it means that a message from another thread reached the thread being streamed.